`composer update`, run by itself, works inside the version constraint a PHP project already has. To upgrade Anthropic's PHP SDK to 1.0.0, the first release that uses Claude API version `2026-10-21`, use `composer require` with the package name:

```bash
composer require "anthropic-ai/sdk"
```

PHP code that calls a Claude model numbered 4.6 or lower on Amazon Bedrock should keep the SDK version it has, since `2026-10-21` isn't offered for those models there.